Fatima edits the README for her team's Rust Model Context Protocol (MCP) server. She has been told that an ownership marker has to be shown to readers, and she is looking for a place where it won't clutter the introduction she polished.

For a Cargo package in the MCP Registry (currently in preview), the recommended pattern is a simple bullet in the README's Links section:

```markdown
- MCP Registry name: `mcp-name: io.github.username/widget-mcp`
```

The registry verifies ownership by looking for this `mcp-name:` token in the README as crates.io renders it to HTML. The name after the token must match the server name in `server.json`, the file that describes the server, so Fatima swaps in her team's own name. Hiding the line in an HTML comment is not an option for Cargo, since crates.io removes comments during rendering.